**Tunnels** is an entry in claude.ai's **Organization settings** for managing Claude Enterprise MCP tunnels, which reach private Model Context Protocol (MCP) servers. Owners see it once Anthropic has granted the organization access, and here an Owner means a member holding either the Owner or the Primary Owner role. One exception applies: organizations in the claude.ai research preview have the page already, and they still have to request access before upgrading.